Overnight, the summary score for a trivia-question generator on the Claude API doubled after a small prompt edit. The developer copied the figure from the aggregate field in the results file and started drafting an announcement.

Before reporting any headline number, he should recompute it himself from the raw rows, using the per-case `grade` values. An aggregate field is not to be trusted, because two kinds of mixup produce phantom breakthroughs. One is mean versus sum: grades get added where they should have been averaged. The other is per-rep versus per-case: a figure counted per repeat run is confused with one counted per test case.

A sum over two reps compared with an earlier per-case mean, for example, would look like a doubling. He loads the `grade` values for both runs, aggregates them the same way, and reports the recomputed figure.